**How to fill in a SKILL.md so that the skill gets used**

These steps follow the `skill-creator` skill from the skill-creator plugin in anthropics/claude-plugins-official, Anthropic's GitHub repository. They apply once the user has been interviewed about what the new skill should do. A skill "triggers" when Claude decides to use it.

1. **Set `name`.** This is the skill's identifier.
2. **Write `description`.** The skill-creator skill treats this field as the primary triggering mechanism. State what the skill does and also the specific contexts in which to use it.
3. **Keep every "when to use" detail in the description.** None of that information belongs in the body of SKILL.md.
4. **Make the description a little "pushy."** The skill-creator skill, which names no particular model version, says Claude currently tends to "undertrigger" skills, meaning it does not use them when they would be useful. Its illustration concerns a dashboard skill, whose one-sentence description gains this addition: "Make sure to use this skill whenever the user mentions dashboards, data visualization, internal metrics, or wants to display any kind of company data, even if they don't explicitly ask for a 'dashboard.'"
5. **Add `compatibility` only if needed.** It lists required tools and dependencies, and it is optional and rarely needed.
6. **Write the rest of the skill.**
7. **Consider the skill description improver.** This separate script optimizes how the skill triggers. It can be run after the skill is done, although the skill-creator skill says the order is flexible.